A hiking-trail guide app quoted the wrong elevation gain for a ridge walk. The developer's log of the session shows the terrain helper starting and finishing, with nothing about how it reached the number.

That log came from the primary thread of a Claude Managed Agents (beta) session, the session-level event stream. Critical events from other threads are proxied there, which is enough to see a subagent's start, its end and blocking events such as permission requests. An individual agent's reasoning and tool calls live in its own session thread.

There are two ways in. Stream the thread at `/v1/sessions/{session_id}/threads/{thread_id}/stream` to follow it live, or list its past events. A thread's stream doesn't replay earlier events, so for a finished job use the list in the Python SDK:

```python
for event in client.beta.sessions.threads.events.list(
    thread.id,
    session_id=session.id,
):
    print(f"[{event.type}] {event.processed_at}")
```